A staffing agency has high turnover, and its per-person Claude spending report is cluttered with accounts that were deleted. The developer carried a filter over from the old reports and received a 400 error.

In the Usage and Cost Analytics API (beta), `exclude_deleted_users` requires `group_by[]=actor`, where an actor is the identity that made a request. Without that grouping, the request returns a 400 error. Adding it fixes the call.

The parameter's effect is narrow. It drops only rows whose `actor` is a user with `deleted: true`. Rows for other identities remain, and so do rows with `actor: null`, which hold unattributed usage. If the agency wants nothing but non-deleted human users, the developer also adds `actor_types[]=user_actor`, the filter that reproduces the legacy Claude Enterprise `user_usage_report` and `user_cost_report`.